Each open browser tab of a wedding-seating planner asks the API for the session, its threads and their events in a loop, just to learn whether the big job is done. With many planners online, the loops add up.

The job is a workflow run in Claude Managed Agents (dynamic workflows, beta, header `managed-agents-2026-04-01`), an execution of an agent-written program that runs many agents. A client's requests to retrieve or list the session, its threads and their events all count toward the read limit for Managed Agents endpoints, so polling spends that limit.

Following the session's event stream is the better route: watch for events such as `workflow_run.status_running`, `workflow_run.status_idle` and `workflow_run.status_ended`. A new connection delivers only events emitted after it opened, so list past events after a reconnect to fill the gap.